**Question: After a mid-answer refusal from the Claude API, the block that was being written is missing from `content`, and the token isn't the fallback credit token my code expects. Bug?**

If Resumable Messages is turned on, that is the intended behavior. With that feature enabled, a refusal (a declined request, marked by `stop_reason` set to `"refusal"`) leaves the interrupted block out of `content`. The response can also return a token that lets you resume on another model.

That resume token replaces the fallback credit token, which is the one that custom retry code redeems to avoid paying for a second cache write. Update your retry logic to expect the resume token, and handle its absence, since a refusal can return one but isn't guaranteed to.